**Q: We're switching Claude Desktop on 3P from Google Cloud's Agent Platform to Google Cloud (Anthropic managed). Which firewall entries stay, and which change?**

The auth entries stay. With either Google provider, Claude Desktop on third-party (3P) needs four hosts for Google auth token exchange:

* `oauth2.googleapis.com`
* `sts.googleapis.com`
* `accounts.google.com`
* `iamcredentials.googleapis.com`

For Google Cloud (Anthropic managed), those four hosts are also needed when the token exchange comes from a helper script that runs `gcloud`, so using such a script doesn't let you drop them.

The inference entry changes. Google Cloud (Anthropic managed) uses `claude.googleapis.com` for both model inference and the model list, in place of Agent Platform hosts such as `<region>-aiplatform.googleapis.com`.